When Claude still has a Slack channel's notes and history but has dropped what it was recently working on at the top level, its session was probably renewed. Claude Tag does this under three conditions: roughly an hour passes without activity in the channel or its threads, the channel's configuration changes after the session began, or the session reaches about a day old and the channel plus Claude's active threads have quieted down. Treat those durations as approximate and subject to change. What gets replaced is the channel's own session, the one responsible for messages posted outside threads.